Setting `workspace_id` in the `anthropic` provider block protects a configuration that manages Managed Agents resources in a freshly created workspace: Anthropic's Terraform provider (beta) stops if the credential acts in any other workspace.

```hcl
provider "anthropic" {
  organization_id = var.organization_id
  workspace_id    = var.workspace_id
}
```

A matching credential can come from `ant auth login --profile <new name> --workspace-id <id>`. On the Claude API the argument normally doesn't select the workspace. The exception, from provider 0.2.0, is an API key (not an Admin API key) with no workspace scope, which acts in the workspace that `workspace_id` names.